**The `tool_use_result` field on `UserMessage`**

`tool_use_result` is a field of `UserMessage`, one of the response types in the Python Claude Agent SDK. Version 0.1.22 of the SDK added it, and it was the one feature listed for that release. Python code that reads `tool_use_result` from a `UserMessage` therefore depends on having version 0.1.22 or a later version installed.